**A silent hello or a missing scorecard row**

Two symptoms have direct explanations. A greeting that gets no reaction means the message event is not being sent or the stream is not connected, which are the jobs of TODO 1 and TODO 2; the error appears in the dev-server log. A gap in the Scorecards table means the analyst session for that ticker never yielded a valid `scorecard.json`. The failure is visible on the dispatch card, and the session link shows what the analyst actually did. Both fixes come from Anthropic's Research Desk workshop in the anthropics/cwc-workshops repository.